Ines leads a small engineering team, and one of her developers keeps asking how numerical Python work gets compiled, spread across machines and queued. She wants to find out whether the Claude marketplace has anything on that stack, and where to look.

Pyvar Arch Compute is a plugin in the Claude marketplace that sits in two categories, Engineering and Code. Its listing gives the scope in one line: "Arch: NumPy/Numba JIT, SciPy, Dask, Ray, Celery+Redis task dispatch". That line names an architecture spanning NumPy with Numba's just-in-time (JIT) compilation, SciPy, Dask, Ray, and task dispatch through Celery with Redis.

Ines can find the plugin under either category, compare the named tools with her developer's questions, and use the listing's "Add to Claude" button if they match.